**Planning room for a long tutoring session**

Sizing a lengthy tutoring conversation on the Claude API means accounting for everything that occupies the context window, and Claude's thinking counts against that window under documented rules. The plan also has to name a model, because models each have their own behavior for which thinking blocks from earlier in the session they keep. Claude Platform covers both the counting and the per-model retention under thinking context and caching.